# Decision guide: do you need PAR or a refresh token in Sign in with Claude?

Sign in with Claude (beta) has two optional additions to its five-step flow, and they answer different needs.

**Do you want the authorization values kept out of the browser?**
Use a pushed authorization request (PAR). Your back end passes the values to `auth.claude.com` along with its client assertion, the short-lived JWT from your identity provider, and gets a short-lived `request_uri` in return. The browser's share shrinks to the client ID plus that `request_uri`.

**Do you want a new ID token while the user stays in your product?**
Use a refresh token. A refresh supplies a new ID token with no trip back to Claude for the user. Choosing it involves these changes:

| Where | What changes |
|---|---|
| App's **Permissions** tab | **Offline access** is turned on. |
| Step 1, the authorization request | `scope` gains `offline_access`. |
| Approval page | The user is asked to let the app keep this access without signing in again. |
| Step 3, the code exchange | The response adds `refresh_token`, which you keep. |
| Step 5, creating or linking the account | The token is stored with the user's `sub` and replaces any earlier one. |

**Who controls the refresh token's connection?**
Each refresh token is part of a sign-in connection. You can end the connection, and the user can end it too.